For a stock-photo tagging pipeline, an engineer has sketched three separate functions to guard incoming agent notifications: one checks authenticity, one rejects old messages, and one parses the JSON.

Anthropic's SDKs cover all three with a single helper for Claude Managed Agents webhooks (beta). `unwrap()` verifies the signature and parses the event in one step. It reports an error when the signature is invalid or when the payload is more than 5 minutes old. The Go SDK spells it `Unwrap()`, and the Rust SDK calls it `verify()`. The helper exists in every SDK except C#, which matters when the engineer picks a language for the receiver.

Every delivery carries the headers `webhook-id`, `webhook-timestamp` and `webhook-signature`. Verification uses the endpoint's `whsec_` secret, set in `ANTHROPIC_WEBHOOK_SIGNING_KEY`.